**Q: An MCP server's discovery response has `"tools": {"listChanged": true}`. Meaning?**

That capability says two things in Model Context Protocol (MCP) version `2026-07-28`. First, the server supports the tools primitive, meaning executable functions that an AI application can invoke. Second, it can honor a `toolsListChanged` filter in `subscriptions/listen`, the long-lived stream that a client opens to receive change notifications.

Seeing `listChanged` doesn't subscribe you to anything, because change notifications are opt-in. A client that opens `subscriptions/listen` and requests the `toolsListChanged` filter receives `notifications/tools/list_changed` when the tool list changes. That message is a JSON-RPC 2.0 notification, so it expects no response.